A Claude Code skill, meaning guidance written once for Claude Code to apply to matching requests, can go wrong in triggering, in loading, through a priority conflict, or at runtime. Claude Academy's course "Introduction to agent skills" teaches how to diagnose all four using two tools. One is the skills validator, and the other is this command:

```
claude --debug
```